"Is there anything in here I could drop?" asks a freelancer who maintains a wedding-speech drafting tool on the Claude API. He pastes a path to the prompt, hoping for faster drafts. He wants a few sentences back, and he has not agreed to spend any API money.

A read-only pass of the `/claude-api prompt-audit` subcommand covers this. The subcommand can do more: it includes billed checks, and it can produce a full report and a diff. None of those is needed to say whether a prompt can be shorter or cleaner. When the question comes up in the `/claude-api latency-optimize` workflow and the prompt text is the lever, the audit only reads, asks nothing and bills nothing. Its findings are folded briefly into the answer: where each problem is, which pattern it matches, and what to do. Each edit described is a proposal until quality and wait time are measured.